**Where should a usage ceiling for a linked customer live?**

*Old habit from other integrations: watch the vendor dashboard and pause an account when it crosses a threshold. Same approach for Claude Platform OAuth linked billing?*

Don't carry that habit over. The figures on the Claude Console User profiles page shouldn't be used to stop a customer's usage at an amount that you choose. They refresh about once an hour, a request can take a few hours to appear, and the page doesn't show what the customer paid.

Stopping usage at a set amount is the job of the customer's own spend caps, so point a customer who wants a ceiling to those. Claude Platform OAuth is a Beta Service, and its behavior can change during the beta.